**A client sends us RAR archives full of PDFs and spreadsheets. Will the code execution tool cope, or do we preprocess everything first?**

The container already has tools for that job. Its command-line tools include unrar, along with unzip, 7zip, bc, rg (ripgrep), fd and sqlite, so Claude can unpack the archive with a Bash command.

The pre-installed file-processing libraries cover the contents. For PDFs there are pypdf, pdfplumber, pypdfium2, pdf2image, pdfkit, tabula-py, reportlab[pycairo] and Img2pdf. For spreadsheets there are openpyxl, xlsxwriter and xlrd. The environment also includes pyarrow, pillow, python-pptx and python-docx. Because the container has no internet access, a format that needs some other package does have to be converted before you send it.